An on-call runbook for a hotel-housekeeping app has one unfinished entry: "swap the GitHub secret on the coding agent's session." The engineer writing it wants Java code that a colleague can follow at night.

With Claude Managed Agents, the repository is mounted as a session resource, and rotating its token through the Anthropic Java SDK's `client.beta()` API takes two steps. The first looks up the ID of the repository resource. The second updates that resource with the replacement token.

```java
import com.anthropic.models.beta.sessions.resources.ResourceUpdateParams;

// Step 1: find the resource ID
var listed = client.beta().sessions().resources().list(session.id());
var repoResourceId = listed.data().get(0).asGitHubRepository().id();

// Step 2: send the new token
client.beta().sessions().resources().update(repoResourceId, ResourceUpdateParams.builder()
    .sessionId(session.id())
    .authorizationToken("ghp_your_new_github_token")
    .build());
```

The lookup comes first because `update` is addressed by the resource ID. In this code, `get(0)` reads the first listed entry as the repository.